**Q: Getting a 404 when I fetch a project tag key from the Claude API. I figured that could only mean a bad ID, but I've checked it three times. What else?**

Two other conditions make Get Project Tag Key (`GET /v1/organizations/apps/project_tag_keys/{project_tag_key_id}`) return `404`.

The first is a missing beta header. The request must include `anthropic-beta: ce-project-tags-2026-10-09`; the SDKs and the `ant` CLI add it for you, but a hand-built request has to set it.

The second is access: a request from an organization that doesn't have access to project tags also gets `404`. The Admin API for project tags is in beta for eligible Claude Enterprise organizations, so if the header is present, check whether your organization has access. Archiving isn't the cause, as the endpoint retrieves archived keys too.